**Q: Once a batch of Claude requests finishes, how do I tell which answer belongs to which prompt, and whether that one worked?**

Use `custom_id`, the label you attach to each request when you create the batch. In the Claude Cookbook's October 8, 2024 tutorial on the Message Batches API, every individual result carried the `custom_id` of its request, such as `simple-question`, `image-analysis`, `system-prompt` or `multi-turn`. Each also had its own result type, such as `succeeded`. With the Anthropic Python SDK's beta methods and an ended batch whose ID is `batch_id`:

```python
import anthropic

client = anthropic.Anthropic()
for result in client.beta.messages.batches.results(batch_id):
    print(result.custom_id, result.result.type)
    if result.result.type == "succeeded":
        # The message can start with a thinking block, so read the text block.
        text = next(b.text for b in result.result.message.content if b.type == "text")
```